To avoid a failed start when rolling back self-hosted Claude Managed Agents, ask two questions about the target release. Does it predate workload authorization grants, the beta feature that gets each agent an OAuth access token? That is true of 0.17 and earlier, where `agent_identity.wag` must not be set. If it has grants, does it know every option that you configured for them? The one to check is `client_id` under `agent_identity.wag`, because setting it prevents startup on a release without that option.